**Research in claude.ai seems cheaper than it should under our project**

*We run lots of Research inside one project, but that project's cost looks low, while a row with no project ID keeps growing. What's in there?*

Probably part of your Research spend. When a Usage and Cost Analytics API report is grouped by project and project tag (beta, header `analytics-usage-cost-2026-08-24`), a portion of each claude.ai Research run's cost lands in a row with no project ID. The chat's own messages still count under the project.

Such rows hold other things as well, including usage from products that don't record a project, and usage outside any project, even when its chat or session has a tag. These rows are expected. Reports that include chat and session tags are handled as a separate case.